Independent proof that new code behaves like the old code is what one Claude marketplace listing says accompanies its modernization work on legacy codebases. The work itself takes the form of an upgrade, a rewrite or a rebuild, and it begins after the user approves a plan. This claim appears on claude.com in the listing for the Code Modernization plugin.